# Worked example: three fixes for one MCP tunnel connector

A team uses a Claude Enterprise MCP tunnel to reach an internal MCP server at `docs-mcp.example.corp:8080`. They name the route `docs_mcp` and add a connector. The log of the tunnel's proxy, the component that forwards requests to the server, leads them through three problems.

**First symptom.** Each request logs `tls handshake failed`. A lone line during a reconnect would be normal, but repetition per request means that Anthropic refuses the proxy's certificate. Of the four listed causes (inactive CA, underscore in the route name, expired server certificate, own certificate missing a requirement), the underscore applies here, because a wildcard certificate doesn't cover that character. The team renames the route `docs-mcp` and applies the change. The new name produces a new connector URL, so they add the connector with that URL.

**Second symptom.** The log now shows `request completed` with status 421. The proxy hands back whatever the server answered without altering it, so the team looks at the server. It is refusing the `Host` header, which holds the internal URL's host and port. Adding `docs-mcp.example.corp:8080` to the server's allowed hosts resolves it.

**Third symptom.** The status becomes 307. The connector URL ends in `/mcp`, and the server redirects to `/mcp/`. For a 301, 302, 307, or 308, the connector URL needs the final path, trailing slash included, so the team ends the URL with `/mcp/`.

The second fix was a server setting and the third was a connector URL edit, which are the two places to correct for a 421 or a redirect.